**What effort level equals a 10,000-token thinking budget?**

*Migrating Python SDK code from Claude Opus 4.6 to Claude Opus 5.6. Current setting: `thinking={"type": "enabled", "budget_tokens": 10000}`. What's the conversion?*

Don't try to translate the number. Claude Opus 5.6 returns a 400 error for thinking budgets and uses effort levels to control how much it thinks. Begin at `medium`, then run several levels against your own tasks and compare the results.

In the Python SDK, the migrated call is:

```python
client = anthropic.Anthropic()

client.messages.create(
    model="claude-opus-5-6",
    max_tokens=16000,
    thinking={"type": "adaptive"},
    output_config={"effort": "medium"},
    messages=[{"role": "user", "content": "..."}],
)
```

The other values you can test for `effort` are `"max"`, `"xhigh"`, `"high"` and `"low"`.